When the first call of a Claude API agent thinks before it responds, the first visible token arrives later; the Claude Cookbook's November 2, 2026 latency eval on 5.5 models found that this decided how soon its phone line began answering. To start the reply sooner, stop that opening call from thinking. You can lower effort, or use the option that matches your model: switch thinking off on Haiku 5.5, or on Sonnet 5.5 use `between_tools`.